**Workplan phases in integration-management**

The tracker kept by `integration-management`, a post-closing M&A skill in Anthropic's claude-for-legal repository, splits its workplan into four phases. Each has a target date counted from the deal's close date. The `day_1` phase targets seven days after close, while the other three match their names.

```yaml
workplan:
  day_1:
    target_date: "[close_date + 7 days]"
    items: []
  day_30:
    target_date: "[close_date + 30 days]"
    items: []
  day_90:
    target_date: "[close_date + 90 days]"
    items: []
  day_180:
    target_date: "[close_date + 180 days]"
    items: []
```